**Four mistaken beliefs about egress from self-hosted Managed Agents sandboxes**

Egress is the outbound traffic of a sandbox, the isolated place where a Claude Managed Agents (beta) session runs its commands. Each belief below concerns Anthropic's `cma-sandboxes` Helm chart for Kubernetes.

**"A fresh install keeps sandboxes off the internet."** The default policies allow the public IPv4 internet. What they block is narrower: private address ranges, the cloud metadata server and the entries in `egress.clusterCIDRs`. If an agent is prompt-injected, any reachable address can receive what it has read.

**"`fqdnGke` adds an allowlist on top of the default blocks."** This mode, available on GKE with Dataplane V2, has no list of blocked ranges at all. It admits whichever address a name in `egress.fqdnGke.hosts` resolves to. A host belongs in that list only when you trust its DNS.

**"Traffic to `api.anthropic.com` can't leak anything."** It can. Sandbox code is able to call the API with its own Developer API key, and from there it can use a feature that contacts other servers, the MCP connector being one. The chart doesn't stop this, since its limits apply to destinations and not to the content sent.

**"Adding a proxy is enough."** Closing the API route takes two measures together. First, place a proxy outside each sandbox that forwards only that session's calls to the API. Second, block every other route to the API. The NVIDIA OpenShell sandbox example in the `anthropics/claude-quickstarts` repository, under `managed-agents/self-hosted-sandboxes/openshell`, demonstrates the arrangement using a spawn script, which is a script that the `ant` CLI calls to launch a sandbox for a session.